# Confirmed and Unconfirmed Curriculum in k12-lesson-differentiation

Anthropic's `k12-lesson-differentiation` skill adapts existing lessons using the Tomlinson framework plus subject-specific access design. The subject-specific pedagogy sits in four reference files (`references/math.md`, `references/ela.md`, `references/science.md` and `references/social_studies.md`), and Claude must load whichever one matches the detected subject. Along with the eight differentiation rules R1–R8, the document content templates and the differentiation.json mapping, these files cover source-lesson identification and curriculum detection. The curricula that the skill detects are Illustrative Mathematics and OpenSciEd.

What Claude may write depends on whether the curriculum counts as confirmed.

| | Confirmed | Not confirmed |
|---|---|---|
| Condition | The teacher explicitly names the curriculum, or the uploaded source lesson references it | It is not detectable from the upload or link, and the teacher has not mentioned it |
| Language | The teacher plan uses that curriculum's discourse language and structures | Instructional moves are described in generic terms |
| Naming | Follows the subject file | No specific module, unit number, lesson number or proprietary routine name |

An upload that references the curriculum is treated as implicit confirmation, so the teacher does not also have to state it.

The restriction in the unconfirmed case is a hard rule. It covers chat messages as well as the documents, and it applies even if Claude recognizes a routine from training. The skill gives an example of the expected wording: Claude writes "a compare-strategies discussion" in place of the routine's trademarked name.